**Reading a project's keys and buckets with curl**

To see which encryption keys and Cloud Storage buckets a Google Cloud project has set for Claude on Google Cloud's Agent Platform, set `PROJECT_NUMBER` to the project's number (the path does not take the project ID) and run:

```bash
curl https://api.anthropic.com/v1/organizations/providers/google/projects/$PROJECT_NUMBER/data_controls \
    -H 'anthropic-version: 2026-10-21' \
    -H 'anthropic-beta: google-managed-data-controls-2026-09-01' \
    -H "Authorization: Bearer $ANTHROPIC_API_KEY"
```

Proof that your organization owns the project is a prerequisite. Because the endpoint is in beta, every request has to send `google-managed-data-controls-2026-09-01` in `anthropic-beta`. This GET request is the Claude API operation called Get Google-Managed Project Data Controls.